A small tutoring app on `claude-haiku-5-5` keeps no copies of its outgoing requests. Its developer sees that earlier reasoning is being dropped and has nothing to compare against.

The sign is an entry in the Claude API response's `input_transformations` array with reason `prefix_binding_mismatch`, which means that something before a thinking block changed after Claude produced it. Without request logs, the API itself can help. The developer sends the same request again with the beta header `anthropic-beta: thinking-binding-controls-2026-08-01` and this setting:

```json
{
  "thinking": {
    "type": "adaptive",
    "block_binding": {
      "prefix_mismatch_behavior": "error"
    }
  }
}
```

The request now fails with the 400 error "The block is bound to a different conversation." Where the API can tell, a further sentence says what differs, such as `system`, `tools`, or the first differing message. That sentence isn't always present, and its wording can change, so a person should read it and code shouldn't match on it.